An IT director runs her organization's Claude Enterprise plan, which is HIPAA-ready. Several analysts have asked whether the Claude tools they run on their own laptops fall under the agreement the organization holds with Anthropic, and she wants to give them an accurate answer.

Anthropic announced that on HIPAA-ready Claude Enterprise plans, Claude Code and Claude Cowork running locally, on a member's own computer, can now be covered under Anthropic's business associate agreement (BAA). This coverage works without zero data retention.

It is available on request. To get it, she asks the organization's Anthropic account team to make the HIPAA configuration available, and the organization's Primary Owner then applies it. The coverage applies to the local modes of Claude Code and Cowork, on the conditions Anthropic sets out in its article on the configuration.